`approval_state` is a required field on a nonconformance report (NCR) in the claude-for-manufacturing plugin's NCR contract, in anthropics/claude-plugins-official. Its values are `draft`, `approved` and `rejected`. When the value is anything other than `approved`, the consuming skill `root-cause-capa` blocks anything customer-facing. The block is partial: the investigation itself may still proceed as a draft.